"Which of Thursday's jobs will get rained out?" a crew lead asks a roofing company's scheduler. The reply from `claude-opus-5-6` requests the company's own calendar function and an online forecast lookup together, yet no forecast results are in it, and the developer suspects an outage.

Nothing failed. The calendar function is a client tool, meaning the application runs it, while web search is run by the Claude API. When Claude calls web search and a client tool in the same group of parallel tool calls, the Messages API returns `stop_reason: "tool_use"` and does not run the search yet.

The scheduler should run its calendar function and return the output as client tool results (`tool_result` blocks) in the next request. The API runs the deferred search in that request. This differs from `pause_turn`, where a long search turn resumes once the paused assistant message is sent back unchanged.